In Anthropic's oncall-kit, Claude's part in detection is limited to "propose-and-tune". It can suggest starter alert rules for new services, and it can point out coverage gaps and tuning changes that come out of the post-incident loop. It does not install anything itself. Humans always put the rules into the team's real alerting tool, where, in the words of the kit's `routines.md` template, "they cannot die silently."